A code-review bot's maintainers import the messages that Anthropic flags into their ticket system. Their parser has a fixed list of sender types and raises an exception on anything else, which would halt the whole import.

A parser that strict is too fragile for the Safety Cases API (beta, part of the Compliance API). When a team reads a flagged message, the result includes `actor` (the recorded sender), `read_reason` (for example `{ "type": "safeguards_review" }`) and `details.content_unavailable_reason`. Anthropic can add new types for all three, and client code should accept the types that it doesn't recognize.

In practice, the importer handles the values that it knows, such as `user_actor`, `api_actor` and `service_account_actor` on Claude Platform, and adds a fallback branch. The fallback can save the raw JSON and continue. Saving matters here, since flagged messages expire at most 28 days after their own `created_at`.